Anthropic's `k12-lesson-differentiation` skill has Claude follow a default tiered science plan with a request for evidence from the last lesson: observation notes, CER (claim, evidence, reasoning) samples, or exit ticket results. Such notes can replace the assumed misconception with a confirmed one. They can also clarify whether students are stuck at the observation→representation step or the representation→explanation step, which shifts where the scaffold focuses. According to the skill's science reference, formative assessment data rarely inverts the default approach in science but meaningfully sharpens it.